The Claude for Legal plugins, according to the project's README, are built with guardrails that reflect the status of their output as a draft for attorney review. Four are named. Every citation carries source attribution. Defaults on privilege and on subjective legal calls are conservative. Assumptions about jurisdiction are surfaced. Explicit gates stand before anything is filed, sent or relied on.